In Microsoft Copilot, where a skill's text goes depends on the configuration, such as M365 Copilot or Copilot Studio: it is pasted into either a custom prompt or a system instruction. Direct upload of knowledge sources is possible for enterprise deployments through Copilot Studio. This guidance comes from the README of the S&P Global Plugin, a partner-built plugin in Anthropic's anthropics/financial-services repository whose skills are markdown files.